**Tracking tasks by ID instead of by snapshot**

An application that follows an agent's tasks through the Claude Agent SDK for TypeScript should keep a collection keyed by task ID and build it up over time, and should not swap in a whole new snapshot list. The reason is a breaking change in release 0.3.142, which moved headless and SDK sessions off `TodoWrite`, a tool marked deprecated since 0.2.136. Four Task tools replaced it: `TaskCreate`, `TaskUpdate`, `TaskGet` and `TaskList`.